**Abnormal endings in plugin eval runs**

When a run in a Claude Code plugin eval ends on an API error, it gets a score of 0 and its graders are not applied. Some other abnormally ended runs still have their output graded. To see the reason a with-plugin run ended abnormally, for example `timed out after 300s`, check the `claude plugin eval` JSON result at `cases[].arms.with[].error`, which otherwise holds `null`.